**Q: Why would the type or size of a chat file come back empty in the Claude Compliance API?**

Both fields are nullable. In the metadata returned by `GET /v1/compliance/apps/chats/files/{claude_file_id}`, `mime_type` and `size_bytes` describe the file's preferred downloadable variant. The `mime_type` field holds a value such as 'application/pdf', but it may be null for files that have no downloadable content, with code-interpreter outputs as one example. The `size_bytes` field gives the size in bytes of that same variant only if the size is known, so it is typed as a number or null. A parser for this object should accept null in both places.